Lena's startup sells a hosted scheduling service with a public API. Customers at many different companies want to use it from Claude, some on their phones and some in a browser, and she ships fixes weekly that everyone should get at once. She first considered sending customers an installable file.

A remote connector is the right fit, and an MCP Bundle (MCPB), the `.mcpb` package that runs a local server for Claude Desktop, is the wrong one. A remote connector runs on the developer's servers via HTTPS and is accessed through Anthropic's infrastructure. It is the choice for cloud services and public APIs with centralized infrastructure, OAuth flows with server-side token management, distribution across Claude on web, mobile, and desktop, centralized updates pushed to all users, and public-facing integrations used by multiple organizations. Lena should build a remote MCP server.